Demanding in writing that someone stop infringing carries risk for the party making the demand. A recipient may answer by filing a declaratory judgment action wherever it chooses, and assertions that overreach or are made in bad faith may be turned against their author, so the letter is an opening move toward litigation. Whoever receives it faces a running clock and a forced decision. This account of cease-and-desist letters is the stated purpose behind the guardrails in the `cease-desist` skill of Anthropic's `ip-legal` plugin (`anthropics/claude-for-legal`).